**A flickering screen during long answers**

While Claude Code writes long responses, Yuki's terminal flickers enough to distract her from the mobile app she is building.

Claude Code has two terminal UI renderers, and the `tui` setting chooses between them. The value `"fullscreen"` selects the flicker-free alt-screen renderer, which has virtualized scrollback. The value `"default"` selects the classic main-screen renderer. With the key unset, Claude Code picks the renderer itself.

Yuki's quickest route is to run `/tui fullscreen`, which writes the key for her; `/tui default` does the same for the classic renderer. She can also add it by hand to any settings file, whether user, project, local or managed:

```json
{
  "tui": "fullscreen"
}
```

Under tmux `-CC` or over SSH to Windows, Claude Code keeps the classic renderer unless `CLAUDE_CODE_NO_FLICKER=1` is set.